# Code Review: A LlamaIndex Query Script Using Claude Opus 5.5

A teammate submitted a Python script meant to reproduce the Claude Cookbook notebook "RAG pipeline with LlamaIndex" (March 1, 2024), which does retrieval-augmented generation (RAG) over documents. In this excerpt, `embed_model` and `documents` were created earlier in the file.

```python
from llama_index.llms.anthropic import Anthropic
from llama_index.core import VectorStoreIndex

llm = Anthropic(model="claude-opus-5-5")
index = VectorStoreIndex.from_documents(documents)
query_engine = index.as_query_engine()
```

**The model line is correct.** The `Anthropic` class is imported from `llama_index.llms.anthropic`, and `claude-opus-5-5` is the ID the notebook uses for Claude Opus 5.5.

**The `Settings` block is missing.** The script creates `llm` and never uses it again. The notebook registers the Claude LLM, the embedding model and a chunk size of 512 on LlamaIndex's `Settings` object, and it does so before any indexing takes place. Please add those three assignments above the index line.

**Indexing matches.** `VectorStoreIndex` comes from `llama_index.core`, and `from_documents` receives the loaded documents as its only argument, just as in the notebook.

**The query engine drops an argument.** The notebook builds its engine from the vector index with `similarity_top_k=3`, so the empty call departs from the example.

The revised excerpt:

```python
from llama_index.llms.anthropic import Anthropic
from llama_index.core import Settings, VectorStoreIndex

llm = Anthropic(model="claude-opus-5-5")

Settings.llm = llm
Settings.embed_model = embed_model
Settings.chunk_size = 512

index = VectorStoreIndex.from_documents(documents)
query_engine = index.as_query_engine(similarity_top_k=3)
```